Async tools on the Claude Messages API let an application answer a slow tool call at once and send the output in a later message, on select models such as Claude Opus 5.5. Handling that output safely is something to plan before building. It matters most in two situations: when a tool takes a risky step, such as a deploy or a payment, and when a tool returns text that comes from outside the developer's control.